**`patch_artifacts.py` checks on written patches**

`patch_artifacts.py`, the script that renders patch products in the Claude Security plugin for Claude Code, validates each `patch_written` unit in `patches.json`. It refuses the record, exiting with code 1 and a message naming the field, when such a unit:

- lacks one of the claims `targeted`, `no_new_vulnerability` or `behaviour_unchanged`;
- has any claim whose state is not `CONFIDENT`;
- omits `untested` or `attack_paths`;
- carries an attack path that is not set aside, meaning its kind is not `set_aside`.